**Hi all, writing cleanup code in Go for Claude Managed Agents. Sessions have both delete and archive, so I went hunting for `Sessions.Threads.Delete` and came up empty. What's the call for a thread I'm done with?**

The call you want is archive. A session thread in Claude Managed Agents (beta) is a per-subagent event stream in a multiagent session, and the ArchiveThread operation archives one:

```http
POST /v1/sessions/{session_id}/threads/{thread_id}/archive
```

In Go the method is `client.Beta.Sessions.Threads.Archive`, alongside `List` and `Get`. The Python and TypeScript equivalent is `client.beta.sessions.threads.archive`. Archiving a whole session is a separate operation, at `POST /v1/sessions/{session_id}/archive`. When you skip the SDK, send `anthropic-beta: managed-agents-2026-04-01` together with your API key and the `anthropic-version` header.